**Why the "Heads up" mod may be absent from Claude Code's plugin list**

Using an LLM gateway, a Claude apps gateway, or a key supplied by an `apiKeyHelper` keeps the mod that writes "Heads up" notes out of `/plugin`. Missing feature flags do the same even on a direct connection, whether the session doesn't fetch them (with `DISABLE_TELEMETRY` set, for example) or it is the first one after an install or upgrade and they haven't arrived. Seeing the mod takes organization availability, v2.1.287 or later, and a direct Claude API connection with a claude.ai account or Console API key. The mod is "You should know".